**Trying a protected MCP server from an editor**

The MCP Inspector isn't the only way to exercise an OAuth-protected Model Context Protocol (MCP) server; you can also connect from a client such as Visual Studio Code. For a server listening at `http://localhost:3000/mcp`, the editor needs that URL and the HTTP option selected. Both are entered after you open the Command Palette and run the command named **MCP: Add Server**.